Before a product launch, a freelance media buyer named Tomas has to think about who will see the ads, which images and music are on hand, and how the ad itself gets made. He wants to see whether Claude's TikTok ads add-on names a tool for each of those steps.

The TikTok for Business plugin in the Claude marketplace lists tools in all three areas. Its audience tools are `dmp_custom_audience_list_get` and `dmp_saved_audience_list_get`. Its creative tools are `creative_portfolio_list_get`, `file_image_ad_search` and `file_music_get`. For ad creation, it lists `smart_plus_ad_create`, the only one of the 24 listed names that ends in `_create`.

These tools belong to the TikTok for Business MCP Server, built on the Model Context Protocol (MCP). Audience configuration and creative operations are two of the four core advertising functions that its listing says the server exposes.